# Pre-release checklist: a Claude API profile for Claude Desktop on 3P

Use this list when reviewing an MDM profile that uses Claude Console sign-in with the Anthropic (Claude API) provider and sets `forceLoginOrgUUID`.

**Organization enforcement**

- Is `enforceConsoleSignInOrgList` in the MDM profile itself? This boolean (since version 5.11492.0) limits Claude Console sign-in to organizations in the Required organization list. The local configuration file, a bootstrap server response and the Admin Console cannot carry it.
- Does the list contain the Claude Console organization's ID? The Claude organization's ID is no substitute.
- Are both values readable? An unreadable key counts as on, and a `[]` or unreadable list then admits no organization.
- Have all devices been updated? An earlier version ignores the key and, on Linux, can reject the whole file.
- Do users know that anyone with a key saved by an earlier version must sign in again?

**Model discovery**

- Is it intended that discovery, which fills the picker from the provider at launch, may not run? With `modelDiscoveryEnabled` unset, the app skips it when `inferenceModels` is set without tier aliases such as `sonnet`. This holds for the Claude API, also on AWS or Google Cloud, and for gateways.

**Fast mode**

- Does `supportsFastMode` appear only on models for which the provider offers it? It brings significantly faster output at equal model quality in Code, at a higher rate. The Claude API, Vertex AI (Claude Fable 5.2, with `inferenceVertexRegion` at `global`, `us` or `eu`) and gateways are the only providers for it.
- Is it on every entry naming the same Claude model? Otherwise none gets it. IDs ending in a date, or not matched to a Claude model with fast mode, are excluded.